Marisol has worked as a line cook for six years and wants to move to a hotel kitchen. She already uses Claude to plan menus and wonders whether she can look for openings in the same place instead of switching to a job site.

The Claude marketplace on claude.com lists an integration named Indeed, with the short description "Search for jobs on Indeed." The listing is at https://claude.com/marketplace/plugins/indeed and carries an "Add to Claude" link, which opens in a new tab. Marisol would visit that page and use the link to add Indeed to Claude. The integration is meant for her purpose: searching for jobs on Indeed from within Claude conversations.